A desktop task given to Claude through the computer use toolset `computer_toolset_20260801` can take several API calls with no new message from the user. After each response with `stop_reason` `tool_use`, the application executes the requested actions, sends back their results and makes another request. A text response from Claude, given when no more actions are needed, ends the repetition. This exchange of tool requests and results is called the agent loop.